Sample skills are what Anthropic offers healthcare organizations as a starting point for tailoring Claude to their own work. According to Anthropic's healthcare solutions page, an organization uses them to customize workflows with its policies, data and use cases. They are mentioned under the heading "Made for healthcare," next to the data that Claude can connect to: the CMS Coverage Database, ICD-10, the NPI Registry and PubMed.